**Tone matching in oc-status**

The oc-status skill, which drafts weekly status requests to outside counsel in Anthropic's litigation-legal plugin (anthropics/claude-for-legal), tells Claude to adapt each email's tone to the outside counsel directive style. That style is recorded in `~/.claude/plugins/config/claude-for-legal/litigation-legal/CLAUDE.md`. The reason given is that legal departments differ: some write with "dear counsel" formality, and others are "first-name-and-bullets." Claude's instruction is to match whichever style the house uses.